**Decision guide: writing a call to action**

A call to action (CTA) tells a reader what to do next. The questions below follow the CTA principles in the content-creation skill of Anthropic's marketing plugin.

**How many primary CTAs does the page or email have?** If the answer is more than one, cut down to one. The skill's reasoning is that too many choices reduce conversions.

**Does the wording use an action verb?** The verbs the skill lists are "Get", "Start", "Download", "Join", "Try" and "See".

**Can the reader tell what happens next?** If not, make the copy specific. The skill rates "Start your free trial" above "Submit" for this reason.

**Is there real urgency?** Create urgency only when it is genuine. Where it is, the skill's samples are "Limited spots available" and "Join 500 teams already using this". Where it is not, leave urgency out.

**Could the reader see a risk in acting?** Reduce it with a phrase such as "No credit card required", "Cancel anytime" or "Free for 14 days".

**Where will the CTA run?** The skill supplies sample wording for five contexts:

- For a blog post, one sample is "Subscribe for weekly insights".
- A landing page can use "Start free trial", "Get a demo" or "See pricing".
- An email might say "Claim your spot".
- On social media, the samples include "Save this for later" and "Link in bio".
- A case study can offer "Talk to our team".